**Q: Do I have to list every MCP tool by name before Claude can use it? That sounds tedious for a big server.**

You don't. With the MCP connector, the beta Messages API feature for remote MCP servers, a toolset holding only `type` and `mcp_server_name` enables all of the server's tools with default configuration. In Python:

```python
client = anthropic.Anthropic()

response = client.beta.messages.create(
    model="claude-opus-5-6",
    max_tokens=1000,
    messages=[{"role": "user", "content": "What's on my calendar?"}],
    mcp_servers=[
        {
            "type": "url",
            "url": "https://example-server.modelcontextprotocol.io/sse",
            "name": "google-calendar-mcp",
            "authorization_token": "YOUR_TOKEN",
        }
    ],
    tools=[{"type": "mcp_toolset", "mcp_server_name": "google-calendar-mcp"}],
    betas=["mcp-client-2025-11-20"],
)
```

The URL is a placeholder for your server's address. Each tool gets the system defaults, `enabled: true` and `defer_loading: false`. Naming tools in `configs` is needed only when some should differ from the rest.